Limiting artifacts to the staff who actually use Claude Design is possible on a Claude Enterprise plan by granting permissions role by role; they appear under Artifacts in the role editor. One consequence is that a design system stays in the standalone Claude Design version when its owner's role lacks design systems. This control covers creating and moving design systems only: one that is shared with the whole organization is not hidden by it. The feature that does this is custom roles.